**Default behavior isn't batching enough. Strongest recommended prompt?**

Claude API, Claude 4 or later, shell-style tools. I want more calls per turn.

**Answer:** When the default isn't sufficient, the recommended system prompt for parallel tool use (several tool calls in one response) is this tagged block:

```text
<use_parallel_tool_calls>
For maximum efficiency, whenever you perform multiple independent operations, invoke all relevant tools simultaneously rather than sequentially. Prioritize calling tools in parallel whenever possible. For example, when reading 3 files, run 3 tool calls in parallel to read all 3 files into context at the same time. When running multiple read-only commands like `ls` or `list_dir`, always run all of the commands in parallel. Err on the side of maximizing parallel tool calls rather than running too many tools sequentially.
</use_parallel_tool_calls>
```

Beyond the basic instruction, it tells Claude to prioritize parallel calls and to err toward more of them, and it supplies two concrete cases: three file reads issued together, and read-only commands such as `ls` or `list_dir` always run in parallel.